**I'm about to enable a plugin that includes a `review` skill, and my team already has a `review` skill in the repo. Will the plugin clobber ours? Should I rename something first?**

You don't need to rename anything, because Claude Code loads both. Plugin skills are namespaced, which means the command includes the plugin's name in the form `/plugin-name:skill-name`. For a plugin called `my-plugin`:

```text
/review             your project's skill
/my-plugin:review   the plugin's skill
```

Both also load when the same-named skill is an enterprise, personal, or nested skill, or comes from a directory added with `--add-dir` or `/add-dir`. The plugin's skill is available wherever that plugin is enabled.